**If I just change the model in an otherwise eligible Messages API request, could retention change under our Legacy ZDR arrangement?**

It could, if the new model is a Covered Model. Covered Models are the Claude models that require 30-day data retention unless your organization qualifies to use them with zero data retention. An existing Legacy zero data retention (Legacy ZDR) arrangement does not automatically extend to them.

The treatment is set model by model: each Covered Model has its own Legacy ZDR rule, listed in Anthropic's model-specific data retention requirements. Check whether the model you are switching to appears there, read its rule, and confirm whether your organization qualifies.